The press-release prompt for AcmeSecurity Pro shows two hallucination safeguards working together in one message to Claude:

```text
Draft a press release for our new cybersecurity product, AcmeSecurity Pro, using only information from these product briefs and market reports.
<documents>
{{DOCUMENTS}}
</documents>

After drafting, review each claim in your press release. For each claim, find a direct quote from the documents that supports it. If you can't find a supporting quote for a claim, remove that claim from the press release and mark where it was removed with empty [] brackets.
```

The opening limits Claude to the supplied documents. The closing paragraph adds a review that deletes unsupported claims and flags each deletion with [].